An independent online bookshop wants a report on what other stores charge. Its developer has written a one-line statement of the job and, separately, a list of things a good report must contain, and is unsure where each piece goes.

In Claude Managed Agents, both belong in one `user.define_outcome` event, the kickoff for a session with a single checkable deliverable. The job statement goes in `description`. The quality list goes in `rubric`, an object of the form `{ type: "text", content: "<rubric string>" }`. The optional `max_iterations` (default 3, maximum 20) completes the event. With the TypeScript SDK:

```typescript
const STARTER_RUBRIC = `# Report rubric
- Every claim cites a source URL
- Includes a summary table with one row per competitor
`;

await client.beta.sessions.events.send(session.id, {
  events: [
    {
      type: "user.define_outcome",
      description: "Write a competitor-pricing report as report.md",
      rubric: { type: "text", content: STARTER_RUBRIC },
      max_iterations: 5,
    },
  ],
});
```

No `user.message` is sent alongside this kickoff.